The help desk at a furniture retailer is tired of saying "no, the button a little lower" to customers. Tomás, their front-end developer, wants staff to be able to mark up the page that both sides are looking at.

In the Zoom Cobrowse SDK this capability is called annotations. The features reference in the partner-built Zoom plugin for Claude (in Anthropic's knowledge-work-plugins repository) says that annotations let agents draw and highlight on the shared screen. Tomás turns them on when he creates the `ZoomCobrowse` instance, by adding a `features` object with `annotations: true` next to `sdkKey` and `token`:

```javascript
const cobrowse = new ZoomCobrowse({
  sdkKey: SDK_KEY,
  token: token,
  features: {
    annotations: true
  }
});
```